Following a merger, a pet-supply retailer is consolidating two Slack workspaces into one. The developer handling the move tries to disconnect the old workspace in claude.ai and is refused, so he turns to his automation scripts, where he finds nothing that can do it.

He has hit a gap in Claude Tag read-only mode, the organization setting that limits manual Claude Tag changes. Some changes it refuses have no Claude Tag API endpoint, and disconnecting a Slack workspace is one of them.

An organization owner has to turn the mode off first, using **API / Terraform read-only mode** on the **Advanced** tab of Claude Tag's **Slack** page in claude.ai. The workspace can then be disconnected. Until an owner turns the mode back on, it refuses nothing, so re-enabling it belongs in the migration plan. The Claude Tag API is a beta for Claude Enterprise organizations only.